What happens to a rule like `minimum`, which the Claude API doesn't support in structured outputs schemas? In Python it can be preserved as wording in the field's description. A function in the `anthropic` package performs that rewrite, working from a raw JSON schema or from a Pydantic model, and it must run before the schema goes into `output_config`. The function is `transform_schema()`:

```python
from anthropic import transform_schema

schema = transform_schema(schema_from_file)  # a JSON schema loaded earlier
output_config = {"format": {"type": "json_schema", "schema": schema}}
```